If a project's `.mcp.json` defines several MCP servers and you want Claude Code to connect only certain ones without a prompt, approve those by name. List the names as they are written in `.mcp.json` under the key `enabledMcpjsonServers`, an array that has no default value. The approval has no effect on a server that `disabledMcpjsonServers` also lists, since that rejection still applies.

```json
{
  "enabledMcpjsonServers": ["memory", "github"]
}
```